**Parsing generated HTML reliably**

Separating code from the rest of Claude's reply is easier when the format is fixed in advance. The system prompt in the Claude Cookbook's frontend aesthetics notebook therefore marks it as critical that HTML arrive inside triple backticks labeled `html`, because the parser depends on that format. In Python, `re.findall(r"```(?:html)?\s*(.*?)\s*```", text, re.DOTALL)` finds the blocks and the first is kept. A reply without any block triggers an error instead of a saved file. The matching lives in a helper named `extract_html`:

```python
html_content = extract_html(full_response)
if html_content is None:
    raise ValueError("Failed to extract HTML from Claude's response.")
```